**To keep the transcript tidy, I strip last turn's "stay on task" note before sending the next Claude API request. Could that be hurting prompt caching?**

It is. Injecting a reminder and deleting it on the following request rewrites history that was already sent, and prompt caching is a prefix match, so the cache breaks from that point on. The cache-preserving version needs no beta: append the reminder as a text block after the `tool_result` blocks in the user message, and never remove it, so earlier copies stay in the transcript. On models that support mid-conversation system messages, the beta `mid-conversation-system-clear-at-2026-08-21` offers another route: a turn-scoped system message with `clear_at: "next_user_message"`, which is also left in the transcript.